A newly licensed agent named Priya has just joined a team. She wonders whether asking Claude about leads will show her records that belong to other people, and whose name will be behind anything she asks it to do.

With the BoldTrail plugin for Claude, both answers come from the account she signs in with. The plugin only recognizes the contacts, offices and records associated with her BoldTrail account and her role. A record that isn't associated with her account and role is outside what the plugin recognizes. On the second question, the listing is direct: "Every action is performed as you." When Priya asks Claude to add a note, create a task or send an email through the plugin, BoldTrail performs that action as Priya, the signed-in user.